**PostHog plugin: EU Cloud and self-hosted setups**

The PostHog plugin for Claude Code has settings for two kinds of PostHog deployment. Users on PostHog's EU Cloud can append this to the MCP URL:

```
?region=eu
```

Self-hosted PostHog instances are supported through an environment variable:

```
POSTHOG_BASE_URL
```

The URL suffix is the setting for EU Cloud users, and the environment variable is the one for self-hosted instances.